A purchase order in the StockPilot workshop needs a supplier, and its `supplier_id` is taken from the result of the supplier ranking. That result is a JSON object such as `{"supplier_id": "SUP-03", "unit_price": 21.40, "lead_time_days": 7, "score": 0.81}`, which reports the winner's price, lead time and score next to its identifier. Returning the pick in this form is the final instruction given to Claude by Anthropic's `supplier-selection` skill.